**I heard the Supabase plugin for Claude Code only has a handful of tools, maybe five or six. True?**

That count is too low. The marketplace listing for the Supabase plugin says it provides over 20 tools for managing Supabase infrastructure. The plugin connects Claude directly to your Supabase backend, and the listing names database management, project operations and development workflows as the purposes of that connection. You reach those tools through natural conversation, meaning that you tell Claude what you want done in ordinary language. A request such as "List all my Supabase projects" is one of the listing's own examples of that style.